**Q: I run an OAuth authorization server that MCP clients connect through. How do I tell them they can use a URL as their client ID?**

Add one property to your OAuth Authorization Server metadata:

```json
{
  "client_id_metadata_document_supported": true
}
```

In the Model Context Protocol (MCP) authorization specification, revision `2026-07-28`, this is how an authorization server advertises support for Client ID Metadata Documents (CIMD). With CIMD, the client identifier is an HTTPS URL that points to a JSON document containing the client's metadata, which suits clients and servers that have no prior relationship. MCP clients SHOULD check for this property. If your metadata lacks it, they MAY fall back to Dynamic Client Registration or pre-registration.